Where the identifier travels matters when you attach a profile to a Claude request on Amazon Bedrock: put it in the body of the request and leave it out of the headers. Check the model as well, because the feature covers only models that accept a user profile ID. These two rules govern user profiles on `bedrock-runtime`.